Several credentials in Hana's Claude API vault have vague labels, and she is about to move one of her team's MCP (Model Context Protocol) servers to a new address. She has been keeping a hand-written note of which login goes with which server, and the note is out of date.

She can check the `auth` object in the results of the beta List Credentials endpoint, `GET /v1/vaults/{vault_id}/credentials`. In Anthropic's example response, the credential's `auth` object holds two entries:

```json
"auth": {
  "mcp_server_url": "https://example-server.modelcontextprotocol.io/sse",
  "type": "static_bearer"
}
```

The `type` value inside `auth` is `"static_bearer"`, distinct from the credential's own top-level `type` of `"vault_credential"`, and `mcp_server_url` is an MCP server address. For credentials shaped like this example, Hana can compare `auth.mcp_server_url` with the old address to find the entries that mention it.